**I've ruled out typos and deletion. What else makes a tag update fail with `404`?**

*The project is in our own Claude Enterprise organization and hasn't been deleted. This Python call still fails:*

```python
client.beta.organization.apps.projects.tags.update(
    "claude_proj_01KGp4eZNug9ri4kE35RSppq",
    tags={"cost_code": "CC-4410"},
)
```

Check two things about the project itself. The beta Admin API project tag endpoints, which set reporting labels on claude.ai projects for eligible Claude Enterprise organizations, return `404` for some projects that do exist in your organization. One known case is a project protected with trusted devices. The other is a project that claude.ai created for a feature of its own.

Those two aren't the only possibilities, since other projects can return `404` as well. Archiving alone wouldn't explain the error, because an archived project's tags can be set like any other project's.